C# code that targets `claude-mythos-5` or `claude-fable-5` through Anthropic's Foundry client has had SDK support since 2026-06-09. On that date both model names were added, and support for server-side fallbacks on refusal arrived in the same change. The release responsible was version 0.7.0 of `Anthropic.Foundry`, the Anthropic C# SDK's Foundry package.